**DataCamp plugin: group assignment tools**

The DataCamp plugin for Claude lists tools for group assignments on its marketplace page, including these four:

```
create_group_assignment
add_member_to_group_assignment
archive_group_assignment
delete_group_assignment
```

Their names describe creating a group assignment, adding a member to it, archiving it, and deleting it. Archiving and deleting appear as separate tools. Managing assignments is part of the plugin's team admin, which the listing says requires authentication.